**If I pause an agent in self-hosted Claude Managed Agents, can I assume that absolutely nothing is running afterward?**

No. Some work can continue during a pause, so don't treat a paused agent as proof that all activity has ended.

The ability to pause an agent was added to self-hosted Claude Managed Agents on December 9, 2026. A single request does two things: it interrupts the agent's running sessions, and it refuses new work for that agent. The refusal stays in place until you unpause the agent.

If your next step depends on the agent being fully idle, read the documentation on pausing an agent first and account for the work that may carry on.